More than 100 security and compliance providers offer integrations with Claude, according to Anthropic. That group takes in Varonis, Vanta, Trellix, Tenable, Sumo Logic, Snyk, Smarsh, SailPoint and Rubrik, together with RelativityOne, Mimecast, Forcepoint, Elastic, Cyera, Cyberhaven, Cribl, Cato Networks and BigID. The integrations from all of these companies and products run on the Claude Compliance API.